# Worked example: compacting one turn and keeping the next (Python, Claude Fable 5.1)

A release-planning chat on Claude Fable 5.1 has four entries in `history`: user, assistant, user, assistant. The final assistant message holds a thinking block. All earlier requests used the constants below. The goal is to summarize the first exchange with Claude API compaction (beta) and confirm that the second exchange's thinking still passes the prefix check, which compares returned thinking with the conversation that produced it.

```python
import anthropic

client = anthropic.Anthropic()
MODEL = "claude-fable-5-1"
BETAS = ["compact-2026-09-04", "thinking-binding-controls-2026-08-01"]
SYSTEM = "You help plan a recipe app's release. Keep answers short."
THINKING = {
    "type": "adaptive",
    "block_binding": {"prefix_mismatch_behavior": "error"},
}

summary = client.beta.messages.create(
    model=MODEL,
    max_tokens=16000,
    system=SYSTEM,
    betas=BETAS,
    thinking=THINKING,
    messages=history[:2],
    compaction={"type": "summarize"},
)
if summary.stop_reason != "compaction":
    raise SystemExit(f"No summary: {summary.stop_reason}")

history = [
    {"role": "assistant", "content": summary.content},
    *history[2:],
    {"role": "user", "content": "Which day should the release go out?"},
]
third = client.beta.messages.create(
    model=MODEL,
    max_tokens=8192,
    system=SYSTEM,
    betas=BETAS,
    thinking=THINKING,
    messages=history,
)
print(f"Dropped thinking blocks: {len(third.input_transformations or [])}")
```

Only `history[:2]` goes to the compaction call, with the same model, system prompt, betas and thinking as the rest of the conversation. A `stop_reason` of `"compaction"` confirms that a summary came back, but it says nothing about the kept thinking. The request named `third` is the one that reveals it.

The rebuilt list follows the test order: block, kept turn, new user message. Two headers appear in `BETAS` because `prefix_mismatch_behavior` depends on `thinking-binding-controls-2026-08-01`, in addition to `compact-2026-09-04`.

Printing `Dropped thinking blocks: 0` after a 200 response shows that the kept thinking held. Had a block failed, the `"error"` setting would have produced a 400.